`notifications/cancelled` does not always oblige a Model Context Protocol (MCP) server to act. Specification version 2026-07-28 lists three cases in which the server MAY ignore it: the referenced request is unknown, processing of the request has already completed, or the request cannot be cancelled. Outside those cases, the server SHOULD stop processing, free the associated resources and send no response.